**What order do things happen in to get MCP server auth working for a Claude Managed Agents session? I'm sketching the Ruby setup script.**

Three beta calls run in sequence, and the later two need the vault's ID. First, create a vault, the container for credentials. Second, add the credential to it. Third, attach the vault when you create the session.

```ruby
vault = client.beta.vaults.create(display_name: "Alice")

client.beta.vaults.credentials.create(
  vault.id,
  display_name: "Alice's Slack",
  auth: auth
)

session = client.beta.sessions.create(
  agent: agent.id,
  environment_id: environment.id,
  async_tools: {type: "enabled"},
  vault_ids: [vault.id]
)
```

In this snippet `auth` stands for your credential hash, such as one with `type: "mcp_oauth"`, the `mcp_server_url` and the tokens. The agent itself only declares the MCP server; no auth goes in the agent definition.